**Q: Error handling basics for an MCP client written in Ruby?**

For a Ruby client of the Model Context Protocol (MCP), wrap tool calls in `begin`...`rescue` blocks, give error messages that are meaningful, and deal with connection issues gracefully. The Ruby client in the "Build an MCP client" tutorial uses the same construct in its chat loop, where `process_query` is the method that handles one query and its tool calls:

```ruby
begin
  response = process_query(query)
  puts "\n#{response}"
rescue => e
  puts "\nError: #{e.message}"
end
```

The error message is printed and the loop moves on to the next prompt. Rescuing isn't enough by itself, since a failing tool shouldn't be expected to raise. Also check `isError` on each tool result and pass it to Claude as `is_error`.